**Q: I always stall when I have to write a job ad. Does Braintrust have anything that helps with that part, or is its AI just for interviews?**

Braintrust has a separate tool for this, called the Job Description Generator. It is a Claude-powered assistant that helps the recruiting platform's clients quickly create compelling job postings, with the purpose of increasing the number of qualified applicants. Anthropic's case study of Braintrust reported that 50% of clients were using it and that those jobs got 25% more applicants. Initial screening interviews are handled by a different feature, AIR (AI Recruiter).